Claude Fable 5.2, Claude Mythos 5.2, Claude Opus 5.6 and Claude Sonnet 5.6 have one thing in common on Amazon Bedrock: each is reachable through the `bedrock-runtime` endpoint and no other. The statement has a condition for half of the group. For Opus 5.6 and Sonnet 5.6 it holds unless Anthropic's docs add Mantle. For Fable 5.2 and Mythos 5.2 it is stated without that exception.